Only one kind of failure should be swallowed when a TypeScript client sends a `user.custom_tool_result` to a Claude Managed Agents (beta) session during dynamic workflow runs: the 400 refusal of an answer, which can happen after the server archived the thread that made the call. Since the `catch` block receives every error from the send, its first statement passes the rest upward by checking for `Anthropic.BadRequestError`:

```typescript
if (!(error instanceof Anthropic.BadRequestError)) throw error;
```

Past that line, the handler logs `error.message` and lets the event loop carry on.